Marisol, an operations lead at a freight company, is setting up Claude for her team's Slack workspace. She assumes she must lend it her own logins for Slack, GitHub and the shipment tracker, and she starts collecting passwords in a note.

Claude Tag, the current Claude app in Slack, works through an agent identity instead. The agent identity is the set of service accounts Claude acts with. In Slack, that account is the Claude app. On code, it is the Claude GitHub App. For every other tool, including her shipment tracker, Claude uses the credentials an admin provisions.

Marisol can discard the note. The remaining job is to have an Owner or a Claude Tag admin add the tracker as a connector, whose credential belongs to the agent identity rather than to her.